**We've got Anthropic's storage webhooks plus a daily look at `status.healthy`. I figure that's full coverage for customer-owned storage, right?**

There's still a hole: short failures. If writes fail and then work again between two of Anthropic's daily checks, you might get neither `external_storage.failed` nor `external_storage.recovered`, and `status.healthy` on the bucket stays unchanged. Both of your signals depend on that check.

The events (organization webhooks, in beta on the Claude API) should be backed by two other signals. First, watch for objects arriving in your bucket while you send requests, which doesn't depend on the daily check. Second, catch up on missed events at a regular interval, such as once a day, because Anthropic doesn't tell you when it drops an event.